**Q: Our team keeps putting off AI tools until things settle down. Did anyone at Canva have advice on waiting versus diving in?**

Samantha Garrett, who heads Canva's internal AI Solutions team, argued against waiting. In Anthropic's customer story about Canva's use of Claude, she said, "It's key to encourage teams to experiment and learn as they go in a space that's changing so quickly." Rather than waiting for all the answers, she said, giving people space to test ideas and adapt helps Canva grow with the technology. Garrett also remarked on the pace she had witnessed: "Never before have we seen new technologies adopted so quickly and integrated so meaningfully as part of the day-to-day."